**`created_by` in `anthropic_beta_bedrock_agent`**

`created_by` is an attribute of `anthropic_beta_bedrock_agent`, the resource that the Anthropic Terraform provider uses for a Managed Agents agent on Amazon Bedrock. Its schema contains four nested attributes: `iam_user_actor`, `person_actor`, `role_actor` and `root_user_actor`. All four are read-only, so they are values to read from the resource and not arguments to set in a configuration.

```text
created_by.iam_user_actor
created_by.person_actor
created_by.role_actor
created_by.root_user_actor
```